Each cluster or host that relies on a leaked connect token drops its connection to a Claude Enterprise MCP tunnel once that token is cut off, and it remains disconnected until a new token reaches it. The Owner performs the cutoff, for a connect token or a setup token alike, by matching the partial **Token** value under **Connect tokens** or **Setup tokens**, opening the three-dot menu and selecting **Revoke**.